**The request form that nobody fills in**

A helpdesk lead at a game studio set up a ticket queue where staff are supposed to ask before adding connectors to their AI assistants. After two months the queue is nearly empty, yet he sees such add-ons on desks all over the office.

Those add-ons are local Model Context Protocol (MCP) servers, programs that an MCP client launches on the user's own machine. Administrators managing them across an organization should assume they will not be asked first, because users install MCP servers the same way they install editor extensions.

His plan therefore has to work without prior requests. He can have endpoint management tooling collect MCP client configuration files, which live in known locations on each platform, to see what is actually installed. He can also publish a short allowlist of vetted servers and make that approved path easier than the unapproved one.